**The iOS side of Zoom's Meeting SDK React Native wrapper**

The `anthropics/knowledge-work-plugins` repository on GitHub contains a partner-built Zoom plugin, a Claude plugin for planning, building and debugging Zoom integrations. Among the reference files for its Meeting SDK skill is a short set of iOS setup notes for the React Native wrapper, the package that lets a React Native app use the Zoom Meeting SDK. The notes present their contents as observations of the package's sample project.

The first observation concerns the Podfile, the file in which an iOS project declares its pods, or native dependencies. In the sample project, the Podfile includes React Native integration along with the required permissions pods.

A second observation concerns initialization. The wrapper accepts three init fields, all of them optional:

- `bundleResPath`
- `appGroupId`
- `replaykitBundleIdentifier`

According to the notes, these fields are relevant for a custom resource path and for screen-share style setups. The notes give that purpose for the three fields as a group.

One piece of advice closes the notes, and it ties the native configuration back to the JavaScript framework. Developers are told to confirm both the iOS deployment target and the Podfile settings against the React Native version that their app uses. The sample project shows what a Podfile for the wrapper contains, but the notes still ask for this check against the developer's own version of React Native.